**Q: I'm new to building on Zoom. What habits should I pick up so my integration stays within the API rate limits?**

Five best practices appear in the rate-limits reference of the Zoom plugin, a partner-built Claude plugin in Anthropic's knowledge-work-plugins repository:

1. **Cache GET responses**, so that repeated reads of the same URL skip the API.
2. **Use webhooks instead of polling**, since polling uses API quota.
3. **Batch operations**, calling list endpoints with pagination in place of individual fetches.
4. **Use QSS for quality data.** QSS is Zoom's push-based stream of Quality of Service telemetry, and it reduces the need to poll the Reports API.
5. **Distribute requests over time**, because a burst sent all at once may hit the rate limit.